A ski-resort concierge bot on Claude Opus 5.6 starts returning a 400 error right after the team adds a message to lower how hard Claude works mid-chat:

```
messages.4.output_config: Extra inputs are not permitted
```

The number 4 is the index, within `messages`, of the effort-only `system` message. The general form is `messages.N.output_config: Extra inputs are not permitted`, and it appears when the beta header is missing. Per-message effort is in beta and needs the value `mid-conversation-output-config-2026-07-01`.

With the Python SDK, the call is `client.beta.messages.create(...)` with this argument:

```python
betas=["mid-conversation-output-config-2026-07-01"]
```

If the resort later moves to the Amazon Bedrock InvokeModel API (`bedrock-runtime`), the same value goes in the `anthropic_beta` array of the request body instead of a header.